**Does billing change when usage moves to a new report line?**

A Claude Team plan owner may notice that some members' usage has left the Chat and Cowork lines in reports and wonder whether costs have changed. The move itself alters neither counting nor billing, because only the place where the usage is filed is different. Those members have access to the new unified Claude experience, which brings chat and Cowork together on web, desktop, and mobile. Their chat and Cowork activity now appears on a separate line named Chat and Cowork unified.